**A teammate is stepping down as `membership_admin` in Claude Enterprise. Can I demote her and appoint her successor with the Admin API?**

Neither step is possible through the API. `POST /v1/organizations/users/{user_id}` sets a Claude Enterprise member's role to `user` or `managed` and nothing else. The three administrative roles are `owner`, `membership_admin` and `primary_owner`, and the endpoint refuses them in both directions. Changing your teammate returns 400 because she currently holds one of those roles, and assigning `membership_admin` to her successor returns 400 because administrative roles can't be granted this way.

Make both changes in claude.ai organization settings, where administrative roles are managed. Keep the API call for moving ordinary members between `user` and `managed`.